**Q: Beyond saving some hours, what does a startup get out of its first agent deployment?**

It gets knowledge about its own situation. Anthropic's "Building AI agents for startups" (November 3, 2025) says first deployments do more than deliver immediate wins, because they teach startups what matters for their specific context. The article lists three lessons: how the company's data integrates with agents, what prompting works for its use cases, and how its workflows need to adapt. These insights, in Anthropic's words, "become the playbook for scaling," so what the team learns on the first project guides how it extends agents to more of the business.